Lena maintains an unattended job that keeps bot identities in sync with a config file. On every run it resends both the description and the role of each one. She wonders whether resending "admin" for a bot that already has that role is harmless.

It may not be. On the Claude API's Update Service Account endpoint (`POST /v1/organizations/service_accounts/{service_account_id}`), setting `organization_role` to `admin` may require an interactive credential, which means a user OAuth token or a Console session. This applies even when the service account is already `admin` and the value would stay the same.

For routine syncs, Lena can leave the role out of the body, since omitting `organization_role` or sending `null` leaves it unchanged:

```json
{"description": "Synced from config"}
```

When she really promotes an account to `admin`, she should be ready to use an interactive credential.